A startup building a live sales-call assistant keeps everything in one Google Cloud project. The team wants Claude access governed by the permissions it already manages there and charged through Google Cloud. It also wants quick output from Claude Opus 5.5.

Claude Models on Google Cloud (Anthropic managed), launched on October 22, 2026, matches that setup. It is the Claude API, operated by Anthropic and reached through your Google Cloud project. Google Cloud IAM controls access, so the team decides there who may call Claude. Google Cloud Marketplace handles billing.

For the speed goal, fast mode is available for Claude Opus 5.5 on this platform. The "Anthropic managed" part of the name matters when choosing, because Claude Models on Google Cloud (Google managed) is a separately named offering.